**Who can actually use MCP App entry points in Claude?**

*My connector has a Community listing in the directory, so I assume anyone who installs it will see my app on the Artifacts page. Right?*

No. An entry point, the mark that lets Claude list an MCP App on the Artifacts page, isn't available to connectors installed from a Community listing. Three limits apply:

- **Connector:** it must be a Verified directory connector or a custom connector.
- **Organization:** the user's organization must have access to entry points.
- **User:** the person needs the unified Claude experience, which combines chat and Cowork.

When any of these is missing, people open your app by asking Claude for it in a conversation.